When a script that Claude wrote reaches a line that invokes a tool, the code execution container stops and waits. The call is then carried out, and it makes no difference whether that happens on the client side or the server side: the result is handed back to the running code, and Claude's context does not receive it. This pause-and-return behavior on the Claude API belongs to programmatic tool calling, abbreviated PTC.